Legacy ZDR, or legacy zero data retention, decides what a company can still get when its page in Anthropic's Verification Portal shows **You're approved** with **Set up organizations**. That status means the terms for Enterprise Frontier Safeguards (EFS, in beta) aren't open to the company. Where Legacy ZDR applies, the data retention exemption remains available through the vendor, so Covered Models, the models that require data retention, run under the vendor's Legacy ZDR. For EFS itself, the company clicks **Contact support**.